**Managed proxy variables on a computer with a system proxy**

A configured system proxy stopped being an obstacle to centrally managed proxy variables on 2026-09-02. In third-party (3P) deployments, Claude Desktop v1.44121.1 made Code, Chat and Cowork sessions honor such values on those computers too. The values belong in the `env` block of either the organization's server-managed Claude Code settings or `managed-settings.json`, and the variables covered are `NO_PROXY`, `HTTP_PROXY` and `HTTPS_PROXY`.